The team behind a language-learning app wants Claude to fix bugs in the app's code when asked in Slack. Claude should also consult the documentation repository, which the technical writers want to edit themselves.

A Claude Tag Bundle, which gives Claude access to GitHub repositories wherever it is attached in Slack, can express this split. Each Bundle has two lists. The write access list appears as `repositories` in the Claude Tag API (beta, Claude Enterprise organizations only), and the read-only list appears as `read_only_repositories`.

The team puts the app in the first list and the documentation in the second:

```json
{
  "type": "bundle_repositories",
  "bundle_id": "capp_011CZkZjLP1cWxj5EtMmdgbq",
  "repositories": ["acme/api"],
  "read_only_repositories": ["acme/docs"]
}
```

Write access includes reading, so `acme/api` needs no second entry for Claude to read it.